**Undoing a hill-climbing round**

Rounds of the `/claude-api hillclimb` loop modify real files in the codebase of a Claude-powered app, so a change that gets rejected after its eval run has to come back out cleanly. The loop makes that possible by storing every round's edit as a diff. Even a newly created artifact, such as a skill file that did not exist before, gets one, with `/dev/null` standing in as the earlier version. The saved diff lives in the round's directory as `vN/change.patch`.